# Choosing how Claude Desktop on 3P authenticates to a telemetry collector

When Claude Desktop on third-party (3P) exports telemetry to your OpenTelemetry collector, three configuration keys affect what accompanies the requests. Two of them are meant for credentials, and one is meant for routing.

**The collector expects a credential that you supply.** Use `otlpHeadersHelper`. Its value is the full path of a script on the device, and the script prints the headers as a JSON object:

```json
{"Authorization":"Bearer <token>"}
```

**You operate the collector, and the user's own token will do.** Set `otlpAuthMode` to `inference-credential`. The app then sends the user's own inference bearer token to the collector. This option suits only a collector that you operate.

**The collector needs headers for routing, such as a tenant name.** Use `otlpHeaders`, a JSON object that maps each header name to its value. The object has to be written as a JSON string. An example object:

```json
{"X-Scope-OrgID":"tenant-a","X-Tenant":"agency"}
```

**Why a credential doesn't belong in `otlpHeaders`.** Claude Desktop treats that key's value as routing settings, so it doesn't encrypt the value on the device. The outcome of putting a credential there depends on where the setting comes from:

- From an MDM profile, the local configuration file, or your own bootstrap server, the app does send the credential to the collector, but the value isn't encrypted on the device.
- In the Enterprise Admin Console, the save is refused when the console recognizes a credential in `otlpHeaders`, for example an `Authorization` header.

A collector that needs no credential and no headers needs none of these three keys.